**Loading a Claude Code policy mod first in its tests**

To put a policy mod ahead of every other mod while `claude plugin test` runs, the test file has to ask for that position explicitly. A policy mod in Claude Code is one that an organization lists in `prependPlugins`, which lets it refuse another mod before that mod loads. The line that asks is `tier('prepend')`, placed at the top of the `.test.ts` file and imported from `claude-code/testing`. Leave the call out, and the kit falls back to loading the mod under test as `user`.